**Adding an alert without losing the formatter**

Wei set up automatic formatting in Claude Code months ago. Today he found a snippet for macOS desktop alerts and is about to paste it over the existing block in `~/.claude/settings.json`, which would discard his formatter.

Both are Claude Code hooks, shell commands run at lifecycle events, and they share a single `hooks` object in which each event name is a key. When the file already has a `hooks` key, the new event goes in as a sibling of the existing ones, and the object is not replaced. Wei places `Notification` next to `PostToolUse`:

```json
{
  "hooks": {
    "PostToolUse": [
      {
        "matcher": "Edit|Write",
        "hooks": [{ "type": "command", "command": "f=$(jq -r '.tool_input.file_path') && npx prettier --write --ignore-unknown \"$f\"" }]
      }
    ],
    "Notification": [
      {
        "matcher": "",
        "hooks": [{ "type": "command", "command": "osascript -e 'display notification \"Claude Code needs your attention\" with title \"Claude Code\"'" }]
      }
    ]
  }
}
```